OpenSEO, a search engine optimization (SEO) plugin in the Claude marketplace, makes its case with a short claim about data: "Without quality data, AI gives generic advice." The statement is the listing's own argument. It appears just before the listing describes whom OpenSEO suits and what work it supports, such as keyword research, competitor research, backlinks and site audits.